Moving a solar installer's quoting agent from a test machine to a clean server, a developer copies over the Python worker script and sets both environment variables. One item is missing from her checklist: the old machine had a `/workspace` folder, and the new server does not.

The script runs `EnvironmentWorker`, the SDK worker that serves tools in a self-hosted sandbox for Claude Managed Agents (beta). It receives its working directory as an argument:

```python
EnvironmentWorker(
    client,
    environment_id=environment_id,
    environment_key=environment_key,
    workdir="/workspace",
    tools=lambda env: [*beta_agent_toolset_20260401(env), get_order_status],
)
```

The directory named in `workdir` must exist before the worker starts. She therefore creates `/workspace` while provisioning the server, ahead of the command that launches the worker. Here `get_order_status` is the installer's custom tool, registered beside the built-in toolset from `beta_agent_toolset_20260401`.